**One hard step late in a cached conversation**

A long coding session on Claude Fable 5.1 reaches a step that calls for a different effort level, and the developer wants the prompt cache kept intact. Since September 1, 2026, a Claude API beta has covered this for that model, Claude Mythos 5.1, and Claude Opus 5. Send the header `mid-conversation-output-config-2026-07-01` and insert into `messages` a `role: "system"` message with `output_config.effort`, which affects later turns. The feature is named per-message effort.